For advertising work on Amazon Ads (Amazon Advertising) and Walmart Connect, the Claude marketplace on claude.com lists a plugin that serves as a retail media agent across both platforms. That plugin is Adspirer Retail Media Ads. In the listing's own framing, the agent is an AI performance marketer for retail advertising, one that operates the way a member of the user's team would.